**Design note: handling responses after upgrading to a Claude 5 or later model**

*Background.* Our service calls the Claude API without a `thinking` parameter and treats the first content block of each response as the answer. On our previous model, omitting the parameter left thinking off. Claude 5 and later models, along with Claude Mythos Preview, turn thinking on in that case; other models leave it off. The C# and Go SDKs name the parameter `Thinking`.

*Decision 1: select blocks by type.* Because a response from the new model can begin with `thinking` blocks, position no longer identifies the answer. The parser will examine each block's `type`.

*Decision 2: resize the output cap.* `max_tokens` limits a request's whole output, counting thinking and response text together, so it has to leave space for both. Our Java and PHP clients spell it `maxTokens`, and our C# and Go clients spell it `MaxTokens`.

*Decision 3: detect truncation.* A response that hits the cap ends with `stop_reason: "max_tokens"`. We will check for that value and treat such responses as cut off.

*Decision 4: do not use effort as a budget.* The `effort` parameter guides how deeply Claude thinks without guaranteeing a number of tokens. We will use it for tuning and rely on `max_tokens` as the hard ceiling on thinking costs.

*Open item.* The ability to disable thinking, and the effort levels at which that is allowed, vary by model. We need to check this for the specific model we adopt before planning to turn thinking off.